The reg-gap-analysis skill, in the ai-governance-legal plugin of Anthropic's anthropics/claude-for-legal repository, treats timing as more than one date. It notes that many AI laws phase in their obligations over 2-4 years, and that the enforcement date is often different from the effective date. Claude is therefore told to note which obligations are live and which are upcoming when it analyzes a regulation.